**Q: How do I track which version of a skill our members are actually getting?**

Watch `claude_skill_served_version_updated` in the Compliance API activity feed (`GET /v1/compliance/activities`). The served version is the version that members get, and this activity records it being updated in one of three ways: an administrator or the owner chose a version, a saved version became the served version, or an accepted library submission was published into the skill.

That type alone can miss changes. A new version that is served as soon as it is saved may appear only as `claude_skill_version_created`, so read both types together. For a skill that works as a plugin, the feed records `claude_plugin_served_version_updated` and `claude_plugin_version_created` instead.